Assuming that a participant's outcome does not change after dropout is the premise of last observation carried forward (LOCF), a method generally not recommended unless it is the standard in the field. An alternative fills the gaps 20-50 times with MICE (multiple imputation by chained equations) or something similar, then pools the results through Rubin's rules, assuming data are missing at random. That alternative is multiple imputation, and both positions come from the missing data guidance of the clinical-trial-protocol skill in Anthropic's anthropics/healthcare repository.